# Worked example: letting sessions use two Console organizations' API keys on a VM

A team runs the Claude Code self-hosted Agent Proxy as the systemd service `agent-proxy` on two VMs. Programs in its sessions already use keys from one Claude Console organization, and a second Console organization that the team also controls must now be allowed.

The operator copies the second organization's full UUID from platform.claude.com/settings/organization, runs `sudo systemctl edit agent-proxy` on the first VM, and enters:

```ini
[Service]
Environment=SELF_HOSTED_AGENT_PROXY_EXTRA_ALLOWED_ORG_IDS=<first-org-uuid>,<second-org-uuid>
```

Both IDs appear because the line has to hold the variable's whole value: it overrides the same variable in the service file. Had an `EnvironmentFile=` file been setting this variable, the operator would edit that file instead, since such a file wins over every `Environment=` line.

The proxy reads its settings from environment variables when it starts, so the edit takes effect only after a restart. The operator keeps the downtime short, because a proxy that stays down longer than a runner's lease can cause the runner to exit and interrupt its sessions. The same edit and restart follow on the second VM, as the variable belongs on every copy of the proxy.

Two limits remain. Any session behind the proxy can now send data to both listed organizations, which is why only organizations under the team's control belong in the list. Certain calls with a listed organization's key may also keep failing, and the team runs programs that need those calls outside the session.